**Someone told me `terraform apply` talks to the Claude API twice. Why would that affect how I set up federation?**

It matters because some identity tokens can be used only once. With the Anthropic Terraform provider (beta), `terraform apply` makes two connections. Where the API accepts an identity token a single time, which is the default on GitHub Actions, the federation environment variables (`ANTHROPIC_FEDERATION_RULE_ID` and the others) fail.

A Workload Identity Federation profile handles this case, because it saves the access token so that the second connection can use it. Set up such a profile for the pipeline and select it with `ANTHROPIC_PROFILE`. The federation variables shouldn't be used as a replacement for the profile, even though both rely on federation.